**Q: Where exactly does decryption happen in an MCP tunnel? I assumed at Cloudflare's edge, like a typical CDN setup.**

Payloads are decrypted on your side. An MCP tunnel on Claude Platform (research preview) uses a layer called inner TLS, which begins at Anthropic's back end and ends at the proxy running in your network. The proxy terminates it with a certificate that only you hold. Cloudflare carries the transport, but neither it nor any other network intermediary can inspect the MCP request or response payloads. Cloudflare does see connection metadata, for example the egress IP address of the host running cloudflared, its tunnel connector, along with connection timing and byte volume.